Local reporters use a tool that answers questions from city council minutes. When one asks about a parking vote, the supporting quote is the entire meeting, from roll call to adjournment. Prompting for shorter quotes is the developer's current workaround.

The length of the quote is set by how the content is divided. On the Claude Messages API, each set of minutes is a `search_result` block whose `content` array holds text blocks, and the text block is the smallest unit that can be cited. Claude cites whole blocks and never a substring within one. With the meeting in a single block, every citation returns all of it as `cited_text`.

Splitting the minutes into one text block per agenda item, with `"citations": {"enabled": true}`, lets a citation cover only the parking item. Its `start_block_index` and `end_block_index` then identify which blocks were used.